The math reference of Anthropic's `k12-lesson-differentiation` skill calls prerequisites non-negotiable in math. Its argument is that math learning is compounding: a student who lacks the prior-grade concept cannot make sense of the current one through scaffolding alone. It adds that the prerequisite gap, not the current-grade concept, is typically the actual obstacle. The reference sets math apart from ELA (English language arts) and science, where it says "same objective, different access" is often sufficient.